Choosing a folder for a scheduled task in Claude Cowork ties that task to the machine: runs happen only when the computer is awake and Claude Desktop is open. That behavior comes from the **Require this computer** setting, which switches on as soon as a folder is selected. Some people won't see that option in Claude Desktop, and in that case an admin has to enable **Computer access**.